**Q: I've been a developer for fifteen years, one ticket at a time. If I start running several Claude Code sessions, what does my day turn into?**

In the traditional pattern, an engineer works on one task and spends a significant part of the day or week on builds, tests and reviews. Switching tasks while waiting is possible, but the context switch is tiring enough that few people do it. With parallel Claude Code sessions, each a full instance on its own task in its own Git worktree, you run several at once, and repeated jobs become subagents with their own context and tool limits. Your job shifts to steering, orchestrating and reviewing all of those sessions. Eventually it extends to building and monitoring loops.